**My manager believes Claude CMEK only accepts brand-new KMS keys and that access always covers the entire organization. True on both counts?**

Neither is true. For Claude's customer-managed encryption keys (CMEK), you can use a key that you already have in AWS KMS by replacing its key policy. One case needs care: if that key already protects Claude data, the replacement policy has to include one more statement beyond the standard template.

On scope, the standard policy ties Anthropic's `kms:Encrypt` and `kms:Decrypt` access to your organization through the `kms:EncryptionContext:anthropic:org_uuid` condition. You can also limit the key to specific workspaces by listing their compartment IDs in the policy. The organization condition stays in place either way, as verification fails without it.